Compliance API integrations are built by security and compliance platforms on top of the Claude Compliance API, the interface for programmatically pulling activity feed events, chat data, and file content. They let a team monitor Claude activity inside the tools it already uses. The underlying API is available to Enterprise plan organizations and to Claude Platform customers in Claude chats.